A large customer tells Delphine, the product engineer behind a project-planning service, that it wants two thousand employees connected to her remote MCP server in Claude without each of them clicking through an approval screen. Her first thought is to build a separate OAuth application for that customer.

Enterprise Managed Auth is the feature for this request. It lets a remote MCP server support auto-connect in Claude: an organization connects its users with an identity assertion instead of an interactive OAuth consent step. The assertion is signed either by the customer's identity provider or by Claude, and Delphine's authorization server needs to support accepting it. A separate OAuth application for each enterprise customer isn't needed. What each employee can reach is best scoped with her service's own per-user permissions rather than with a per-tenant OAuth app.